**New to Nextflow here. What do the flags in the run command mean, and what do I type if the run dies partway?**

The nextflow-development skill in Anthropic's bio-research plugin calls out four key flags in its `nextflow run` command. `-r` pins the pipeline version. `-profile docker` runs the pipeline with Docker, and on an HPC system you use `singularity` in place of `docker`. `--genome` takes an iGenomes key that names the reference genome. `-resume` continues from a checkpoint. That last flag also handles a failed run, which the skill resumes like this, with your pipeline's name in place of `<pipeline>`:

```bash
nextflow run nf-core/<pipeline> -resume
```